**Reference table: five jobs Anthropic cannot do for a self-hosted sandbox**

With Claude Managed Agents (beta), Anthropic secures session and work queue integrity, multitenant isolation, and agent-context minimization in every environment. If you self-host, tools execute in a sandbox that you operate, and a worker process of yours handles the sessions. Five jobs are then beyond Anthropic's reach.

| Anthropic cannot | The reason |
|---|---|
| Know that your environment service key (`ANTHROPIC_ENVIRONMENT_KEY`) leaked | It can detect anomalous usage patterns, which is not knowledge of a compromise. |
| Verify your worker build | It does not inspect your image or runtime. |
| Isolate tools inside your sandbox | Its security boundary stops at the sandbox. |
| Enforce a permission policy against code on the worker's host | The policy governs the model's tool calls, not other code on the host. |
| Enforce data retention in your environment | Delivered content is outside its data lifecycle controls. |

The last three rows concern what happens after work arrives on your infrastructure.

**Isolation.** Whether one tool execution can interfere with another in the same sandbox depends entirely on separation that you build.

**Policies.** A permission policy determines whether the model's call to a tool runs, and its effect ends there. Code on the same host can still get at a custom tool's implementation or credentials directly. Any custom tool that needs `always_ask` or `auto` should be served from a process that the sandbox cannot reach.

**Retention.** Conversation content and tool outputs pass through your worker and stay in your environment. From the moment they arrive, keeping, redacting, or deleting them falls to you.